**Letting colleagues use the same setup**

Gareth manages a customer support team at a company on Claude's Enterprise plan. He built a Claude project with product manuals and reply guidelines, and teammates keep asking him to email the files so they can rebuild it themselves.

Project sharing removes the need for copies. People on Team or Enterprise plans can share a project with other users in their organization, so the team can work from Gareth's project directly. He opens it, clicks "Share project" to the right of the project name, adds his teammates with a permission level each, and clicks "Share."

Two conditions apply. The plan must be Team or Enterprise, and the organization's admin must not have turned off project sharing. If Gareth finds he cannot share, that admin setting is the thing to ask about.